# How to update message code for the Claude C# SDK v13

Version 13.0.0 of the `Anthropic` package is the first to send API version `2026-10-21`. In v12, `MessageParam` and `BetaMessageParam` were classes with a settable `Role` and `Content`. Each is now a union of three classes, one per role. Work through these steps.

1. **Fix construction.** The `Role` enums in `Anthropic.Models.Messages` and `Anthropic.Models.Beta.Messages` no longer exist. Delete `Role` and name the class; the conversion to the union is implicit. `new UserMessageParam("Hello, Claude")` is an alternative form.

```csharp
// v12
Messages = [new() { Role = Role.User, Content = "Hello, Claude" }],

// v13
Messages = [new UserMessageParam { Content = "Hello, Claude" }],
```

2. **Rename content types.** Change `MessageParamContent` to `MessageContentParam`, and `BetaMessageParamContent` to `BetaMessageContentParam`.

3. **Rebuild system content.** `SystemMessageParamContent` accepts a string or a list of `TextBlockParam`. Its beta counterpart, `BetaSystemMessageParamContent`, accepts a string or a list of `SystemMessageContentBlock`. Passing a `List<ContentBlockParam>` or a `List<BetaContentBlockParam>` no longer converts.

4. **Check beta settings.** Only `BetaSystemMessageParam` has `ClearAt` and `OutputConfig`.

5. **Update role comparisons.** The union's `Role` is a `MessageParamRole`, or a `BetaMessageParamRole` in beta:

```csharp
if (message.Role.Value() == MessageParamRole.Assistant) { }
```

6. **Move `with` expressions.** `Role` and `Content` are readable on the union but can't be set there. Get the role's class from `TryPickUser`, `TryPickAssistant`, `TryPickSystem`, `Switch`, or `Match`, and apply `with` to it.

7. **Handle `null`.** Because `BetaSystemMessageParam` may omit `Content`, `BetaMessageParam.Content` can be `null`.